Faster delivery without any loss of reliability was the need that preceded the Claude Code pilot at Medgate, a telemedicine company operating in Switzerland and Germany. Engineers there were facing changing regulatory requirements and an expanding backlog of features. In the view of Head of Product Development Stefan Vogel, development cycles were turning into bottlenecks to healthcare innovation, and Medgate had to speed up while its existing systems stayed "bulletproof."